**Where do I add Notion in the Claude Tag settings?**

*Got my Notion integration secret. Where does it go in Claude Tag?*

As an admin, open Organization settings > Claude Tag > Claude's connectors (https://claude.ai/admin-settings/claude-tag?access=connectors), click Add, and select Notion. Fill in the connect form with the internal integration secret from Notion, then click Connect to save the connector. Decide on reach before that last click: the first credential you add for a service from the Claude's connectors tab is on in every workspace and channel as soon as it's saved. If the form offers to include the Notion plugin, keep that box selected.